**Auto mode and `sandbox.autoAllowBashIfSandboxed`**

In Claude Code's auto mode, where a classifier reviews actions instead of the user, `sandbox.autoAllowBashIfSandboxed` doesn't approve commands. A bare `Bash` ask rule therefore applies to every Bash command. This behavior requires Claude Code v2.1.345 or later. To let the classifier decide, remove the rule or narrow it to specific commands, as in this example:

```text
Bash(git push *)
```